# Worked Example: A Cache-Heavy Product Manual Assistant on Claude Opus

An assistant answers questions about a 50,000-token product manual held in the Claude API's prompt cache. In one month it handles 2,000 questions, each a cache hit, meaning a read of the cached prefix. That totals 100 million cached tokens read, plus 2 million uncached input tokens and 1 million output tokens. Cache writes are left out to isolate the other charges.

Anthropic quotes rates in USD per MTok (million tokens), so $5 / MTok means $5 for every million tokens.

| Model | Cache reads | Input | Output | Total |
| :-- | :-- | :-- | :-- | :-- |
| Claude Opus 5.6 or 5.5 | 100 × $0.20 = $20 | 2 × $4 = $8 | 1 × $20 = $20 | $48 |
| Claude Opus 5, 4.8, 4.7, 4.6 or 4.5 | 100 × $0.50 = $50 | 2 × $5 = $10 | 1 × $25 = $25 | $85 |
| Claude Opus 4.1 or Opus 4 | 100 × $1.50 = $150 | 2 × $15 = $30 | 1 × $75 = $75 | $255 |

Claude Opus 4.1 and Opus 4 are retired except on some cloud platforms. The table also holds token counts equal, although Claude 4.7 and later models use a newer tokenizer that yields approximately 30% more tokens for the same text.

The 100 MTok of reads would cost $10 on Claude Sonnet 5.6 or 5.5 ($0.10 / MTok), $20 on Sonnet 5, Fable 5.2 or Mythos 5.2 ($0.20), $25 on Fable 5.1 or Mythos 5.1 ($0.25), $30 on Sonnet 4.6, 4.5 or 4 ($0.30), and $100 on Fable 5 or Mythos 5 ($1). Anthropic publishes its most current prices at claude.com/pricing.